An AI agent that starts work at a scheduled time, or in response to an event in one of a user's apps, is what Gumloop's Claude Marketplace listing calls "Always on and proactive." Such agents run in the cloud. Team chats and channels are another place where the agents can appear, since the listing says Gumloop lets users bring agents into them.